**Getting back chats, recordings and recaps from Claude**

A person hoping to retrieve their Claude chats, account user data, the voice recordings they shared with Anthropic, or their saved monthly recaps (with some exceptions) will find these in a Claude data export. The same export will not return an original file they uploaded, such as a spreadsheet attached to a chat. Anyone looking for the saved Personal Finance dashboard will not find it either, since exports don't yet cover it.